**Why would I block minor upgrades on a GKE cluster just to run Claude agent sandboxes? That goes against my habits.**

Sandboxes can fail after GKE automatically upgrades to the next minor version. For that reason, the `cma-sandboxes` Helm chart for self-hosted Claude Managed Agents (beta) requires a maintenance exclusion that blocks minor version upgrades. The cluster must be on GKE 1.35, or on 1.36.3-gke.1767000 or a later 1.36 version.

You still upgrade, but you do it yourself. An exclusion lasts no longer than the end of support for the cluster's minor version. Before the exclusion ends, follow the "Upgrading a GKE cluster" steps in the chart's install guide on GitHub.